**I've got last spring's Access Transparency export sitting in a bucket. Is it useful for anything now?**

It has two uses with the transparency log (beta). First, it is valid input to `axt-verify events FILE`, which proves at any later date that your copies are still committed in the log under its current checkpoint, the latest signed statement of the log's contents:

```bash
axt-verify --org 25f6429a-3293-49bf-afed-cb312911554b events spring-export
```

Second, it is your baseline for the feed itself. That command does not re-read the Activity Feed, so it cannot tell you what the feed serves today. To detect an older event removed or rewritten there, re-export the same range and compare the result with the copies you kept.